**Q: I've always wrapped message content in a list when doing MCP sampling, even for one line of text. I assumed it had to be an array. Does it?**

No. The `content` field of a Model Context Protocol (MCP) `SamplingMessage`, the type for a message sent to or received from an LLM API, accepts either one `SamplingMessageContentBlock` or an array of them. A plain question can be a single object:

```json
{
  "role": "user",
  "content": {
    "type": "text",
    "text": "What is the capital of France?"
  }
}
```

Your array form is valid too. Because both shapes are allowed, code that reads these messages needs to handle an object as well as a list. `SamplingMessage` is deprecated as of protocol version 2026-07-28 (SEP-2577) and remains in the specification for at least twelve months.